`Hub` is the shared Python class at the center of the Claude Cookbook's async multi-agent orchestration recipe. It keeps three things per agent: an inbox list, an `asyncio.Event` used for blocking waits, and a status entry. `register(name)` sets an agent's status to "active". `new_name(prefix="helper")` generates a numbered name such as helper1, registers it and returns it.

```python
class Hub:
    def __init__(self):
        self.inbox: dict[str, list[dict]] = defaultdict(list)
        self.event: dict[str, asyncio.Event] = defaultdict(asyncio.Event)
        self.status: dict[str, str] = {}
        self._ids = itertools.count(1)

    def register(self, name: str):
        self.status[name] = "active"
        _ = self.inbox[name], self.event[name]
```